**tres-wallets-upload: mutation errors and rejected credentials**

The tres-wallets-upload skill in the TRES Finance plugin for Claude Code creates wallets and exchange accounts by sending a mutation (a GraphQL write call) through the TRES MCP. It defines two separate recoveries. If the mutation returns an error, Claude shows the error per wallet and offers a retry. If exchange credentials are rejected, Claude shows the validation error and prompts the user to re-enter the credentials.